**Finding out which plugins people actually use**

Dana runs internal tooling for a logistics company. Her manager wants to know which plugins were installed on a particular day, and which ones were actually invoked. Dana would like to get those numbers from a script.

The Claude API answers this with Get Plugin Usage, an endpoint in its organization analytics API. She calls it with a GET request:

```
GET /v1/organizations/analytics/plugins
```

The endpoint returns usage per plugin for a given day, and it covers both installs and invocations. That fits her manager's question, because the two kinds of usage are reported for each plugin.

Get Plugin Usage is also paginated, meaning that results are delivered in pages. Dana's script therefore needs to work through the pages to collect the day's full set of per-plugin results.